**How does Claude know to look at its memory folder? I never told it to.**

**Answer:** The API tells it. Whenever the memory tool is in your tools list, the Claude API adds text to Claude's system prompt. That text starts with this line:

```text
IMPORTANT: ALWAYS VIEW YOUR MEMORY DIRECTORY BEFORE DOING ANYTHING ELSE.
```

The added text also tells Claude to record progress in memory during the task, because Claude's context window might be reset at any moment. This is how details saved as notes, in files outside the conversation, come back later. Memory still returns only what was saved, so name the details you want kept, for example with "Save each rule and decision for this task in memory." in your own system prompt.